**Controlling how a style appears in `/config`**

When someone runs `/config` in the Claude Code terminal and opens **Output style**, the picker shows a custom style's label along with its descriptive text. Both come from the YAML frontmatter at the top of the style's Markdown file. With nothing set for the label, Claude Code uses the file name. To show something else, set the `name` field, and to supply the explanatory text, set `description`. Neither field is required.

```yaml
name: Diagrams first
description: Lead every explanation with a diagram
```